Three offers is the maximum after a cash forecast: one most relevant next step and up to two nearby ones, with anything the owner already declined that session left off. A flagged payroll crunch points to `/plan-payroll` ("can I make payroll"). Pulling collections forward is handled by `invoice-chase` ("Who owes me money?"), and `/close-month` ("Close the month") gives the next forecast clean books. Claude follows this routine after running the cash-flow-snapshot skill from Anthropic's small-business plugin.